**What does a fully specified config for clearing tool results look like, and what does each key do?**

Here is a customized `clear_tool_uses_20250919` edit for Claude API context editing. It goes in the `context_management` argument of `client.beta.messages.create(...)` in the Python SDK, alongside `betas=["context-management-2025-06-27"]`, since the feature is in beta:

```python
context_management={
    "edits": [
        {
            "type": "clear_tool_uses_20250919",
            "trigger": {"type": "input_tokens", "value": 30000},
            "keep": {"type": "tool_uses", "value": 3},
            "clear_at_least": {"type": "input_tokens", "value": 5000},
            "exclude_tools": ["web_search"],
        }
    ]
},
```

`trigger` is the threshold: clearing begins once the prompt exceeds 30,000 input tokens. `keep` is how many tool uses remain afterward, three in this case. `clear_at_least` is optional and sets the minimum number of tokens to clear, here 5,000. `exclude_tools` names tools that are left out of clearing, here `web_search`.